When an MCPB bundle (a local stdio MCP server packaged with its runtime) must ask the user for a value during installation, manifest schema v0.4 demands three things for each input. The form label is given as `title`, and the help text beneath the input as `description`. The kind of value is given as `type`, with five choices: `"string"`, `"number"`, `"boolean"`, `"directory"` and `"file"`. An input titled "Max results", for instance, has `"type": "number"`. Each such setting is one keyed entry in the manifest's `user_config` block.